**Theory of Change as context for Claude**

A Theory of Change model states how a program's actions lead to results and then to impact. It is the required context when Claude builds a program design toolkit in Excel. You can provide information on the model itself, or share documentation covering the program's inputs, outputs, immediate outcomes and goals. One suggested form is: "If we do X → then Y happens → leading to Z impact".